`database.url` in `cma-server-values.yaml` is the PostgreSQL connection string for the self-hosted Claude Managed Agents server on Kubernetes. Replace the host with your database's address, and drop `require_auth` when the database doesn't store passwords as SCRAM. A fresh install pairs it with `earlierNames: false` and a `default` environment in the namespace `cma`:

```yaml
earlierNames: false   # a new install
database:
  url: host=10.20.0.5 port=5432 user=cma_server dbname=cma_server sslmode=require require_auth=scram-sha-256
environments:
  - name: default
    namespace: cma
```